**Q: I assumed only Pro users needed usage credits for long context. I'm on Max and want Sonnet 4.6 at 1M tokens in Claude Code, so I can skip that, right?**

No, the Pro condition you remember is for Claude Opus 4.6. Claude Sonnet 4.6 has a broader rule: in Claude Code on paid Claude plans, usage credits must be enabled to access its 1M token context window, and the only exception is usage-based Enterprise plans. Max is not exempt.

With usage credits enabled, run the `/model` command in Claude Code and select:

```
claude-sonnet-4-6[1m]
```

Someone on a usage-based Enterprise plan still makes the same `claude-sonnet-4-6[1m]` selection with `/model` to get 1M tokens, but doesn't need usage credits enabled for it.